**Q: My understanding is that Austin Lau's Claude Code workflow for Google search ads draws on real performance data. Do I have that right, and what did it gain him?**

You do. The workflow that the Anthropic growth marketer built for Google's responsive search ads uses existing campaign and ad performance data to help inform which types of messaging resonate with prospects. According to Anthropic's January 2026 article, it saved hours per week on copy creation and character validation, the checking of copy against Google's strict character counts. With less time going to mechanical tasks, Lau could run more copy experiments and iterate faster on what performed best.